`ant auth status`, a command of the Anthropic CLI, shows the active workspace, which makes it the check to run when a Claude API resource seems to have vanished. An agent, session or file that "disappears" usually reflects a token scoped to a different workspace than the one that created the resource, because the API lists only what belongs to the token's workspace.

```sh
ant auth status
```

Compare the workspace that it reports with the one in which the resource was created.